**Q: Newbie shell scripter. How do I get an agent ID from `ant` into a variable, or feed a few IDs to another command?**

On a list endpoint of the Anthropic CLI, `--transform id -r` prints one bare ID per line. Add `--max-items N` to bound how many come back, with no need for `head`. For a single Managed Agents agent ID:

```sh
FIRST=$(ant beta:agents list --transform id -r --max-items 1)
```

For several, the line-per-ID output composes with `xargs`:

```sh
ant beta:agents list --transform id -r --max-items 3 \
  | xargs -I{} ant beta:agents retrieve --agent-id {}
```

Don't mistake `--limit` for the cap. List endpoints in `ant` paginate automatically, and `--limit` only sets the server page size, while `--max-items` caps the total number of results.